The attorney brief in the gap-surfacer skill of Anthropic's regulatory-legal plugin is meant for non-lawyers who have not yet had a gap closure or compliance certification reviewed by an attorney. Under what could go wrong, it lists an overbroad certification, an unresolved residual obligation and an inconsistent prior position. Under what to ask the attorney, it suggests three questions: "is this truly closed; should we risk-accept with rationale instead; do we need outside-counsel concurrence". The plugin is part of the claude-for-legal repository.